An integration developer at a small consultancy is writing internal notes on what Claude can do with documents stored in Zoom. He needs two exact names: the operation that writes a new document and the one that reads an existing document back.

The partner-built Zoom plugin in Anthropic's knowledge-work-plugins repository gives both. According to its zoom-mcp skill, the official documented tools for Zoom Docs are `create_file_with_content` and `get_file_content`. They go with the dedicated `zoom-docs-mcp` server, the MCP server that the skill names for Zoom Docs creation and retrieval.

For writing, the skill shows `create_file_with_content` called with a name and a body:

```text
create_file_with_content
  file_name: "Q1 Planning — Action Items"
  content: "# Action Items\n\n- Owner: ..."
```

In his notes, the developer puts `create_file_with_content` under creation and `get_file_content` under retrieval.